**Q: I plan a lot of trips and would like one tool for everything. Can Novasol in Claude sort out my flights and a rental car, and then pay for the cottage?**

It can't do any of those three things. The Novasol plugin for Claude is limited to searching self-catering holiday rentals, as its Claude marketplace listing states. The listing spells out the exclusions. On accommodation, it leaves out hotels and city apartments for short-term urban stays. On transport and bundles, it leaves out flights, car hire and package holidays. Aggregate price statistics are also outside its scope, and so is any booking or payment action. For your trip, the plugin can help you find the cottage, while the flights, the car and the payment have to be handled elsewhere.